**Which directory should my Claude Managed Agents agent save its charts to if I want my Python backend to pick them up afterward?**

Have it write them to `/mnt/session/outputs/`. Files that the agent writes there during a session can be listed with `client.beta.files.list` in the Anthropic Python SDK. Pass the session's ID as `scope_id`, and include the beta flag `managed-agents-2026-04-01` in `betas`:

```python
files = client.beta.files.list(
    scope_id=session.id,
    betas=["managed-agents-2026-04-01"],
)
for f in files.data:
    print(f.id, f.downloadable)
```

The entries are in `files.data`. Expect that list to hold the files you mounted into the session as well, and expect a lag of about 1-3 seconds after the `session.status_idle` event before new outputs appear.